An HTTP 200 status with the body `{"claude_file_id": "claude_file_xyz789", "id": "claude_file_xyz789", "type": "claude_file_deleted"}` means that the file `claude_file_xyz789` was deleted, permanently and irreversibly. The ID appears twice because the deprecated `id` field repeats `claude_file_id`. A response of this shape is the success result of the Delete file endpoint, `DELETE /v1/compliance/apps/chats/files/{claude_file_id}`, in the Claude API's Compliance API.